**Q: Does /comp-analysis give one market number or a range?**

A range. The /comp-analysis skill in Anthropic's HR plugin (repository anthropics/knowledge-work-plugins) tells Claude to provide percentile bands at four points: the 25th, 50th, 75th and 90th percentiles. Each percentile is given for three measures, which are base, equity and total compensation. The skill also asks for location adjustments and company-stage context to go with those figures, where company stage means startup vs. growth vs. public. In the output template the bands appear as a Market Benchmarks table with one row per percentile and columns for Base, Equity and Total Comp.